**Q: My understanding is that Coinbase's Claude-powered help center search draws on Coinbase's own material. Have I got that right?**

That's right. Anthropic's case study says the help center search leverages Coinbase's existing knowledge bases and customer data. Claude has two roles in it: enhancing the relevance of search results and generating concise answers. Among the outcomes reported for Coinbase, the case study lists significant improvements in search relevance for the AI-powered help center. Help center search is one of three key systems where the cryptocurrency exchange integrated Claude, the others being its customer support chatbot and its agent assist tool.